**Q: I'm new to account planning and just started using the Common Room plugin with Claude. When it builds the list of people at a company, how does it pick who shows up, and what labels do they get?**

A: The stakeholder mapping step of the plugin's `generate-account-plan` command decides this. Claude is instructed to fetch the top 5 contacts at the company, sorted by member score in descending order, so the highest-scoring people come first. Each of those contacts then gets one of five classifications:

- Champion
- Economic Buyer
- Influencer
- End User
- Unknown

The results feed the Stakeholder Map in the finished account plan, which groups people under headings for Champions, Economic Buyers, Influencers and End Users.